**Comparison: visible and hidden functions in the Claude Cowork data**

Anthropic's study "How people are using Claude Cowork" classified sampled sessions of Claude Cowork, its agentic product for the chat interface, into 20 categories. Some business functions can be read from the results, and others cannot.

| Function | Share of sampled sessions, May 11–31, 2026 |
|---|---|
| Research and intelligence | 6.4% |
| Data analysis and business intelligence | 5.8% |
| Sales and revenue operations | 4% |
| Meeting and conversation intelligence | 1.8% |
| Legal and compliance | 1.3% |
| Customer support | 0.8% |
| Marketing, finance, HR | No standalone category |

Anthropic described research, data analysis, sales, and legal work as categories that mapped cleanly onto recognizable knowledge-work functions, and it noted that meeting intelligence and customer support appeared as well. For marketing, finance, and HR, Anthropic named "business process and operations" as the best representation, and said this is likely part of why that category took up a third of all usage.

Two conditions apply to all the shares. First, they come from three recent complete weeks. Anthropic avoided a longer period because shares moved around May 11 in a manner consistent with a labeling-pipeline change rather than a change in user behavior. It said the figures were calculated wholly after that change and hold under either explanation.

Second, they are not shares of purely workplace activity. The sample drew on external organizations and not individuals, yet roughly 5% of sessions were personal assistance, hobbies, or companionship-style conversations.